**What setup does the Claude Agent SDK Hello World example need after npm install?**

Hi all, total beginner here. I installed the packages for the TypeScript Hello World demo of the Claude Agent SDK. Is there anything else to prepare, like credentials or folders?

**Answer:** Two steps remain. First, put your Anthropic API key in an environment variable. Second, create the folder layout.

```bash
export ANTHROPIC_API_KEY="your-api-key"
mkdir -p agent/custom_scripts
```

Each folder has a job. `agent` is the working directory where the Claude agent operates. `custom_scripts`, inside it, is the only location where JavaScript and TypeScript files may be written. That restriction comes from a hook in the example, which is a function that intercepts the agent's tool calls before they execute.